**Is `using Anthropic;` the only line I need at the top?**

*A friend sent me a snippet that streams from Claude and collects the reply with an aggregator, but the top of the file was cut off. I added `using Anthropic;` and assumed that covers it.*

Add two more. The Claude API C# SDK pattern for streaming with an aggregator starts with three using directives:

```csharp
using Anthropic;
using Anthropic.Helpers;
using Anthropic.Models.Messages;
```

These sit above code that builds a `MessageCreateParams`, creates a `MessageContentAggregator` (the helper that collects events as they are read), loops over `client.Messages.CreateStreaming(parameters).CollectAsync(aggregator)`, and ends with `aggregator.Message()` to get the final `Message`. That aggregator is the one for `client.Messages`; `client.Beta.Messages` uses `BetaMessageContentAggregator`.